A member of a Claude Team plan starts with Skills already enabled for the organization by default. A member of an Enterprise plan may not be able to access Skills yet, because access there depends on a step that an organization Owner takes first. Both Code execution and Skills must be enabled, and one without the other is not enough. The Owner handles this in Organization settings.